For a quick demo, Elena is building a single web page with a text box that sends questions to Claude. She puts the client code straight into the page's JavaScript and finds that it won't work there.

This is deliberate. The Anthropic SDK for TypeScript (`@anthropic-ai/sdk`) is intended for server-side TypeScript or JavaScript applications, and web browser use is disabled by default to avoid exposing secret API credentials.

Elena has two paths. She can move the call to a supported server-side runtime, such as Node.js 20 LTS or a later non-end-of-life version, and have the page talk to that server. Or she can enable browser support by explicitly setting `dangerouslyAllowBrowser` to `true`. The second path switches off the safeguard that protects her secret key, so she weighs that exposure before choosing it. Without that explicit setting, browser support stays off.